While naming a new line of hot sauces, a small food producer learns that a very similar name was once registered but has since lapsed. She wonders whether that old entry can be ignored. The `/ip-legal:clearance` trademark skill in Anthropic's claude-for-legal repository has Claude record a status for every similar mark: registered, pending, abandoned or cancelled. According to the skill, a dead mark is not a bar, but it can be relevant to fame and to a predecessor's rights, so it is recorded along with the live ones. When the senior (earlier) mark turns out to be abandoned, weak, old or in a different class, the skill has Claude flag it for attorney review, because the triage will not make that call itself.